**When an update discards what was stored**

Normally an omitted field survives an agent update in Claude Managed Agents (beta), but two kinds of change bring defaults back. Suppose `workflows` is stored as disabled and you send `{"type": "enabled"}`: the `type` differs, so the new object replaces the old setting and the fields you didn't include get default values. To reset a setting or field on purpose, along with everything nested in it and regardless of its stored contents, send `null`. Both behaviors apply to updates that remain on the `multiagent_20261001` type, which isn't available on Amazon Bedrock.